**"Successfully replaced text at exactly one location."**

This plain sentence is the sample confirmation an application gives Claude after applying a `str_replace` edit. It travels under the `user` role, in the message that follows Claude's `assistant` turn requesting the change. To link the confirmation to the request, the application takes the `id` of Claude's `tool_use` block and places it in `tool_use_id`. In Python the block looks like this:

```python
{
    "type": "tool_result",
    "tool_use_id": "toolu_01PqRsTuVwXyZAbCdEfGh",
    "content": "Successfully replaced text at exactly one location.",
}
```

The block type is `tool_result`, used here with the Claude API text editor tool.